**Q: Chunked mic uploads to Zoom Scribe: how long per chunk, and how many at once?**

Start with 5-second chunks and keep 2–3 chunk requests in flight. That is the starting cadence recommended by the `scribe` skill in the partner-built Zoom plugin for Claude, which gives `5-10 seconds` as the acceptable range for chunk size.

These numbers apply to browser microphone pseudo-streaming with Zoom AI Services Scribe: capturing audio in short chunks, uploading each one through an async fast-mode wrapper, polling for completion and appending the transcripts in sequence. The skill treats that approach as a fallback demo pattern, not the preferred production architecture.